While debugging a podcast-research agent, a developer sees tool calls touching a lowercase, hyphenated folder she never created, and wonders where the name came from.

It comes from her memory store, the Claude Managed Agents feature (beta) that holds text documents across sessions. Each attached store is mounted in the session's sandbox as a directory under `/mnt/memory/`. The directory name is a slug, meaning a filesystem-safe version of the store's display name: the name is lowercased, and each run of non-alphanumeric characters is replaced by a single hyphen. A store named "Demo Memory" therefore mounts at `/mnt/memory/demo-memory/`.

The rule helps her recognize folders in logs. When code needs the exact location, it should read `mount_path` from the session's memory-store resource. Amazon Bedrock works differently: there the agent uses service-run memory tools instead of a mounted directory.